`POST /v1/messages/batches` is the route of the Message Batches API on Claude Platform. Requests sent to it are ordinary Messages API requests, but they are processed asynchronously: the developer submits a group of them as a batch and collects the results later. Pricing is 50% of standard prices, and the reduction covers all token usage in the batch. In the TypeScript SDK (`@anthropic-ai/sdk`), the related methods live under `client.messages.batches`.